Streamed text sits two levels inside a Claude API event, so C# code unwraps it in two steps. The outer question is whether the `RawMessageStreamEvent` is a content block delta, an incremental update to a content block. The inner question is whether that delta is text. In the C# SDK they are answered by `TryPickContentBlockDelta` and `TryPickText`, as in this small helper:

```csharp
void PrintText(RawMessageStreamEvent streamEvent)
{
    if (!streamEvent.TryPickContentBlockDelta(out var delta)) return;
    if (!delta.Delta.TryPickText(out var text)) return;
    Console.Write(text.Text);
}
```